A heading with nothing under it should never appear in a growth pulse report. If there is no data for a part such as "What's working", Claude is told to drop that part entirely, header included. The instruction comes from the output template of the growth-pulse skill, one of the skills in the Small Business plugin that Anthropic publishes in the anthropics/knowledge-work-plugins repository.